**Deciding whether an event meets IND safety reporting criteria**

Whether a single event, or a group of events, meets the criteria for Investigational New Drug (IND) safety reporting is something the sponsor determines, helped by a recommendation. An FDA draft guidance, "Safety Assessment for IND Safety Reporting," says that recommendation should come out of regular review of important safety information, with extra reviews when they are needed. As quoted in the protocol template of the clinical-trial-protocol skill (Anthropic's anthropics/healthcare GitHub repository), the guidance makes this review and recommendation the primary role of the sponsor-chosen safety assessment committee.